Three lookups come back from Fatima's recipe server in one round, and she wonders how Claude will know which answer belongs to which request. Her first idea is to prefix each output with the tool's name.

The Kotlin MCP (Model Context Protocol) client tutorial uses identifiers. Every `tool_use` block, the part of Claude's reply that requests a tool, has an `id`, and each result carries the `id` of the block it answers:

```kotlin
ContentBlockParam.ofToolResult(
    ToolResultBlockParam.builder()
        .toolUseId(toolUse.id())
        .content(result.content.filterIsInstance<TextContent>().joinToString("\n") { it.text })
        .apply { if (result.isError == true) isError(true) }
        .build(),
)
```

`toolUse` is the `ToolUseBlock` and `result` is what `mcp.callTool` returned. Matching ids, together with sending the assistant turn back exactly as returned, keep the conversation valid for the next call. The client runs protocol version 2025-11-25 (latest stable Kotlin SDK) and cannot reach servers that accept only 2026-07-28.